**`disableRemoteControl` and Desktop SSH sessions**

`disableRemoteControl` turns off Remote Control in Claude Code, but it works only where Claude Code reads it. In a Desktop SSH session, which the Claude desktop app opens on another machine over SSH, Claude Code runs on the remote machine and uses that machine's settings. An organization that deploys the key only to employees' computers therefore leaves those SSH sessions able to connect to Remote Control.